**Q: I'm new to administering Claude for Government, and a couple of coworkers say they got turned away when they tried to log in. Is there anywhere I can see who that's happening to?**

Look at the **Rejected sign-ins** list on the tenant's Identity and access page, which tenant administrators manage. It shows people who tried to sign in and were turned away, for example because no routing rule matched them. A routing rule is what places a person in an organization, and a new person whom no rule matches is refused. Each entry records who tried and when.

To investigate an entry, click **Test in preview**. That loads the person's email address into Preview routing, which shows how they would be routed without changing anything.